Error handling that only catches 400 responses covers one of two cases when Claude Haiku 5.5 conversation history gets modified. Changing the `system` prompt, the `tools`, or an earlier message invalidates the thinking blocks that follow, which are the content blocks carrying the model's reasoning. Sometimes the Messages API answers with a 400 error, and sometimes it doesn't. An integration has to recognize and deal with the rejected request as well as the case without that error. Both outcomes stem from failing the prefix check on thinking blocks.